Documents at a chemical distributor already carry Microsoft Purview sensitivity labels (MIP labels). A developer wants uploads to claude.ai accepted or refused by label alone, without her service having to receive and parse whole files.

File checks, a beta part of Inference hooks for Claude Enterprise organizations, fit this. With **Check files** on, a `file` event fires before a covered file is stored, and the organization's AI security server gets a file frame holding the file's metadata and sensitivity labels. The server reads the label and returns allow or deny. **Send file content**, which would add the whole file, can stay off.

She should not treat this as complete coverage. File checks apply to only some uploads on claude.ai, miss some ways that content reaches Claude, and cover less than the conversation-level hook that spans all Claude products.